**Tying each delta to a mechanism**

A mechanism, in eval hill-climbing on a Claude-powered app, is what explains why a score changed between rounds. Every delta should be tied to one through an identifiable behavior. Evidence can be a shift in how often the mechanism engaged, or specific cases that flipped in the traces (the recorded runs). Where no such behavior can be pointed to, the apparent win is as likely to be noise or a measurement artifact as a real improvement, and it deserves distrust.